The S&P Global plugin's listing shows how Claude can preview earnings before they are released, using the example prompt "Prep me for Salesforce's Q3 earnings". The listing says this yields a research report covering recent performance, competitor landscape, consensus estimates and key themes to watch. The report is sourced from S&P Capital IQ.